Shelf cards for a wine importer are drafted by Claude in a tool-use loop: Claude calls one tool for the producer's details, calls another for the vintage data, then writes the card. Cards are printed weekly, so the developer would like to process them in bulk, but the back-and-forth gets in the way.

The loop can be reshaped to fit the Batch API, Claude's cost lever for work nobody is waiting on. The application pre-fetches the inputs that the tools would have returned, here the producer and vintage records, places them in the prompt, and flattens the loop into one request per card.

Flattening should be avoided when it changes how the model reasons. If Claude chooses its second lookup based on what the first returned, the single request may be a different task. Run the eval on the flattened version, and revert if pass rate drops.